Developers who want a Claude Managed Agents session to stop making model requests after a set amount of spend can give it a hard cap at creation time. The platform tallies the session's consumption continuously using public list rates, a figure known as list cost, and sends no further model requests when that tally hits the cap. This optional feature is the session budget, passed as `budget` in the session create call.